An infrastructure engineer reads that a Claude Code release made its remote connection check in far less often, and he worries that a dropped link will now take minutes to recover. The change is in Claude Code 2.1.70 and concerns Remote Control. While a session is connected, the `/poll` request now goes out once per 10 minutes; it used to go out every 1–2 seconds. Anthropic's changelog puts the reduction in server load at about 300×. The slower rate applies only while connected. Reconnection is unaffected, because loss of the transport immediately wakes fast polling again, so his concern about slow recovery doesn't follow from this change.